Rendering a backyard layout takes a garden-design app a good while, and users who type "actually, skip the pond" during the render get nothing back until it finishes. The agent runs on Claude Managed Agents, where by default an agent does nothing else until its tool calls have results.

Async tools change this. In a session that has them, the agent can keep working and reply to messages while the render call is still running. They are turned on when the session is created, shown here with the Python SDK:

```python
session = client.beta.sessions.create(
    agent=AGENT_ID,
    environment_id=ENVIRONMENT_ID,
    async_tools={"type": "enabled"},
)
```

The team should budget for the trade-off: async tools can add runtime and token cost. They also change how the client must answer calls, they need a model that supports them, and they stay off on Amazon Bedrock and on a self-hosted Claude Managed Agents server.